**Q: I wrapped my eval's Claude API call in a loop that retries immediately until it succeeds. Any retry beats no retry, right?**

No. In an eval runner, a zero-delay retry loop is worse than having no retries at all. Without retries, a transient error such as a 429 or 529 gives you a spurious failure. With instant retries, two larger problems appear. Cost multiplies invisibly, because the repeated attempts are easy to miss until the bill arrives. A single 429 can also escalate until the whole batch is torn down.

Replace the loop with backoff that includes jitter (a randomized delay between attempts), set a maximum number of attempts, and write the attempt count onto each result row so that the retries can be seen in your data.